A site reliability engineer at a consulting firm is writing down what the meeting-booking service should do when Zoom answers slowly, refuses requests for a while, or never sends word that a meeting ended.

The Zoom plugin in anthropics/knowledge-work-plugins names three fallback mechanisms in its distributed meeting architecture. The first is retry with exponential backoff plus jitter for retriable failures, listed as `429/5xx/network`: waits grow with each attempt and include a random addition. The second is a circuit breaker around the Zoom API dependency, which stops calls for a period after repeated failures; the example `CircuitBreaker` class defaults to a threshold of 5 failures and a cooldown of 15,000 milliseconds. The third is a reconciliation poller for when webhook delivery is delayed or missed, which pulls meeting data over REST instead of waiting for the event.